# An annotated settings file for interactive Claude Code use

Variables under the `env` key of `~/.claude/settings.json` apply every time `claude` runs, however it was launched. This file turns on four features for someone who works over SSH.

```json
{
  "env": {
    "CLAUDE_CODE_NO_FLICKER": "1",
    "CLAUDE_CODE_NATIVE_CURSOR": "1",
    "CLAUDE_CODE_NONBLOCKING_STDOUT": "1",
    "CLAUDE_CODE_NEW_INIT": "1"
  }
}
```

**`CLAUDE_CODE_NO_FLICKER`** enables fullscreen rendering, which is a research preview. It reduces flicker, and memory stays flat as a conversation grows long. The variable takes priority over the `tui` setting. You can also switch by running `/tui fullscreen`.

**`CLAUDE_CODE_NATIVE_CURSOR`** replaces the drawn block at the input caret with the terminal's own cursor, so the blink, shape, and focus behavior you configured in the terminal carry over. The value `0` is equivalent to no value at all: where the terminal's cursor is already on in a session, `0` doesn't bring the block back.

**`CLAUDE_CODE_NONBLOCKING_STDOUT`** protects the session from a terminal that has stopped reading. Output goes through a second, non-blocking file descriptor, so a stalled SSH connection or a paused tmux control-mode pane can't freeze Claude Code. The feature requires v2.1.261 or later and applies on macOS, Linux, and WSL, provided stdout is a terminal.

**`CLAUDE_CODE_NEW_INIT`** changes the `/init` command into an interactive setup flow. It first asks which files you want generated, with CLAUDE.md, skills, and hooks among the choices, and then explores the codebase and writes them.